Most of the available gain arrived at the middle price point in one of Anthropic's research measurements. Going from $3.85 USD to $4.77 USD per task raised the score 1.9 points, from 60.2% to 62.1%. The top setting, at $6.10 USD, reached 62.5%, or 2.3 points over the bottom one (95% interval 1.3 to 3.3). Those three steps are the `low`, `medium`, and `high` effort levels of Claude Fable 5.1, measured November 3, 2026, on the 44 fully graded tasks of DeepResearch Bench II.